**Our reviewers are new to Enterprise Frontier Safeguards. What do they need to be able to do in the Cloud Storage bucket to work through Safety Cases?**

Reviewing and responding need different permissions. For review under Enterprise Frontier Safeguards (EFS, in beta), your team needs to list and read files in five folders of the customer-owned Cloud Storage bucket: `transcripts/`, `review-cases/`, `review-summaries/`, `review-notices/`, and `review-responses/`. All five are inside your organization's folder, which is named after your Anthropic organization ID.

Responding to a case takes one more permission: creating files under `review-responses/`. A reviewer with only list and read access can look at a case but can't submit a response file.